Which Opus versions accept a chosen inference geography? On all three platforms that list data residency (the Claude API, Claude Platform on AWS and Claude Models on Google Cloud (Anthropic managed)), Messages API requests can set `inference_geo` with the same six. For Managed Agents, the same six are listed on the Claude API and Claude Platform on AWS only. They are Claude Opus 4.6, Opus 4.7, Opus 4.8, Opus 5, Opus 5.5 and Opus 5.6.